# Decision Guide: Which MCP Inspector Client to Start

The MCP Inspector tests and debugs Model Context Protocol servers, and it offers several ways to work. The choice depends on who reads the output and what the machine can display.

**You want to explore a server by hand.** Use the Web client, a full graphical inspector in the browser. It is the richest surface and the default mode, so no flag is needed. Give it a local stdio server command, or give it nothing and add servers from the UI.

```bash
npx @modelcontextprotocol/inspector node path/to/server/index.js
npx @modelcontextprotocol/inspector
```

**You need to see an MCP App.** The Web client is again the answer, since that is where MCP Apps are rendered. MCP Apps is one of the official extensions the Inspector supports, along with Skills, Tasks, Events and Enterprise-Managed Authorization. For HTTP servers, the Inspector additionally reads Server Cards (SEP-2127) to import, compare and check them.

**A program consumes the result.** CI jobs, shell pipelines and coding agents are served by the CLI client, which is scriptable and machine-readable. This command lists a server's tools and exits:

```bash
npx @modelcontextprotocol/inspector --cli node path/to/server/index.js --method tools/list
```

**You want interaction without a browser.** When a browser is unavailable or unwanted, `--tui` opens an interactive terminal UI:

```bash
npx @modelcontextprotocol/inspector --tui node path/to/server/index.js
```

**Many commands must share one connection.** The `@modelcontextprotocol/inspector` package also installs `mcpdo`, a connection client that connects to a server once and keeps that connection open across many commands. It runs on the same core as the other clients, and it is experimental.